**Creating a FHIR resource only if no match exists**

A FHIR client can ask for a resource to be created only when no existing one meets a search criterion. A 201 response means nothing matched and a new resource was made; a 200 response means a match was found and the existing resource came back instead. The criterion travels in a header such as `If-None-Exist: identifier=http://mrn|12345`. The fhir-developer skill in Anthropic's Claude for Healthcare plugin calls this operation conditional create.